Keyboard input, forms, file uploads, JavaScript and waiting each map to members of the browser tool family in the Claude Messages API. The keyboard members are `type`, `key` and `hold_key`; the others are `form_input`, `file_upload`, `javascript_exec` and `wait`. To override one, a request adds that member's name as a key in `configs`, such as `configs.javascript_exec`. These members come with the browser toolset, declared once in `tools` as `{"type": "browser_toolset_20260801"}`.